Every time a sales team's CRM helper reads part of a page, the developer's code restarts its element counter at one. Soon "Edit contact" opens when Claude meant "Add note", and no error appears anywhere.

The browser use tool (`browser_toolset_20260801`) on the Claude API, used here with `claude-fable-5-1`, identifies elements by references like `ref_4`, which the application's executor assigns in `read_page` and `find` output. A reference is scoped to the tab that produced it and remains valid until that tab navigates or its DOM changes materially.

Claude may still hold references from an earlier read. Renumbering them silently invalidates those, so an executor must leave already-issued references for a tab unchanged until that tab navigates. The fix is one mapping per tab that persists across reads, so `ref_4` keeps pointing at the same node.